On the **Advanced** tab of a Keycloak client, a contractor for a tile manufacturer once entered a mapping, and nobody has since confirmed that it has any effect. The client represents the company's self-hosted Claude Managed Agents deployment, which signs the workload authorization grants that the realm accepts for a stock-lookup MCP server. The setting is **Custom audience mapping**, which maps the deployment's identity provider to the realm's issuer URL.

To check it, change the mapping's value on the deployment's client and have the test agent call a tool, using a new session and a vault credential with every scope. The session's deployment log must show an `answer` of `invalid_grant`. Then put the original value back, after which the same call must work.

Changing this value can stop any agent, so when the test is repeated after an upgrade, it runs while no agent works.